**Q: I've been working with Claude Code in my terminal all afternoon, and the job needs an MCP server I set up locally. How do I keep it going after I leave my desk?**

Use Remote Control, the Claude Code feature that keeps the session running on your machine while you steer it from a phone or browser. It fits when work is already under way locally or needs something only your machine has, and both apply here. Run this in the session:

```
/remote-control
```

Your computer has to stay on, and the `claude` process has to keep running. Remote Control is available on Pro, Max, Ultra, Team, and Enterprise plans, and API keys aren't supported. On Team and Enterprise, an Owner must first enable the Remote Control toggle in Claude Code admin settings.